# Replacing a laptop API key with a named AWS profile in TypeScript, Go or C#

This guide is for Claude Platform on AWS code that started out with an API key and should now sign requests with SigV4 (AWS Signature Version 4) through a named AWS profile. The SDK clients involved are in beta.

**1. Confirm the package and client.**

| Language | Install | Client |
| --- | --- | --- |
| TypeScript | `npm install @anthropic-ai/aws-sdk` | `AnthropicAws` |
| Go | `go get github.com/anthropics/anthropic-sdk-go/v2/aws` | `anthropicaws.NewClient()` |
| C# | `dotnet add package Anthropic.Aws` | `AnthropicAwsClient` |

**2. Delete the key option.** It is `apiKey` in TypeScript, `APIKey` in Go and `AwsClientOptions.ApiKey` in C#. This step is required, because a key passed at creation has top priority and would hide the profile. An explicit access key and secret key pair also ranks above a profile, so remove that too.

**3. Set the profile option.** Use `awsProfile` in TypeScript, `AWSProfile` in Go or `AwsClientOptions.AwsProfile` in C#.

**4. Consider the shell.** A leftover `ANTHROPIC_AWS_API_KEY` variable does not override a profile passed at creation. It does rank above the default AWS credential provider chain, so it takes over if the profile option is later removed.

**5. Make sure a region resolves.** SigV4 signing needs one. The client first checks its own option (`awsRegion`, `AWSRegion` or `AwsClientOptions.AwsRegion`), then `AWS_REGION`, then `AWS_DEFAULT_REGION`. Of these three languages, only TypeScript goes on to read the AWS config file. For Go and C#, set the option or export a variable:

```bash
export AWS_REGION='us-west-2'
```